**I assumed I had to put `cache_control` on every static section of my Claude prompt: one for tools, one for instructions, one for examples. Is that required?**

No. One breakpoint, meaning one block marked with `cache_control`, placed where your static content ends can be enough. Claude's prompt caching performs automatic prefix checking: given that single marker, the system locates the longest prefix that an earlier request has already written to the cache and reads from it.

Two conditions apply. The match must be an entry that some prior request wrote, and the search covers at most 20 block positions per breakpoint. Extra breakpoints, up to 4 per request, are for cases such as sections that change on different schedules.